**A 400 error after switching to `claude-opus-5-6`**

When an application starts receiving 400 errors after it moves to Claude Opus 5.6, the settings in the request are one possible cause. Sampling parameters, prefill, and forced tool use are all among the settings that can trigger that status on Claude Opus 5.6. Anthropic collects them in the model's migration guide, under the heading "Request requirements", at https://platform.claude.com/docs/en/models/opus-5-6/migration-guide#request-requirements.